Before approving IPv6 for Claude's tools, a network administrator at a telecom vendor asks two questions. Does it change which hosts the tools may contact? And can she list the lab's IPv6 addresses to allow them?

In Claude Desktop on 3P, the third-party deployment, `workspaceVmIpv6Enabled` gives the workspace VM an IPv6 address on macOS and Windows, but it is not a network access control. A separate key, `allowedEgressHosts`, still decides which hosts tools can reach. It does so by name, and the decision holds over either protocol, IPv4 or IPv6.

The answer to her second question is no: `allowedEgressHosts` does not accept IPv6 addresses, so the lab's servers have to be listed by host name. She should also make sure that her own network filters the allowed hosts over IPv6 the way she intends.